**Q: I added `$packageManagers` to our egress allowlist so the agent can install npm and PyPI packages. That only opens package registries, right?**

No, it opens more than registries. In Claude Desktop on third-party (3P), the `$packageManagers` entry in `allowedEgressHosts` covers the sites of common package managers and also includes `github.com`. A shell command can therefore send data to GitHub, and it can do so with any account's credentials, including an account outside your organization.

```json
{ "host": "$packageManagers", "surfaces": ["claude", "code"] }
```

To see every host that the entry stands for, add it in the in-app configuration window and go to the **Egress** section. The entry requires Claude Desktop 20.3155.0 or later, and earlier versions ignore it.